**Q: I let Claude use my calendar in our team's shared Slack channel. Doesn't that mean any coworker in there can now ask Claude to read it?**

It doesn't. Claude Tag uses your personal connectors, the tools on your own claude.ai account, only while it works on a request that you made yourself. A request from someone else neither uses nor controls your connectors, even when the two of you share the channel. Suppose a teammate posts the same calendar request you did, word for word. Claude never turns to your connector for it. It can offer to use the calendar connected on your teammate's own claude.ai account. What everyone in the channel does share is access to any Claude Tag connectors that an admin attached to it.